"Hundreds remaining, and still refused" is the bug title at a music streaming service. Its internal viewer for cloud-run sessions got a 429 from Anthropic's Compliance API, while `anthropic-ratelimit-requests-remaining` on that same response showed plenty of room.

The headers are accurate, but they describe a different limit. The remote session endpoints carry a second request budget, keyed to the parent organization, on top of the shared limit of 600 requests per minute. When that second budget refuses a request, any `anthropic-ratelimit-*` headers on the response describe the shared limit. The `retry-after` header is always `1`, a minimum wait rather than the actual reset time. Neither value shows when the second budget recovers, so the viewer should wait at least 1 second and back off exponentially if the 429 repeats.